**My understanding is that Recruiter BFF's interview guide gets updated as I move through interview rounds. Is that correct?**

Correct. The skill responsible is interview-guide-engine, and the Recruiter BFF listing in the Claude marketplace says it keeps the guide current round by round after building it. The guide is specific to the role and draws on two inputs, the job posting and your own background. Mentioning an upcoming interview or screen is one of the situations in which this skill of the plugin is used.